The IT lead of an architecture firm manages who can open which system from one central login service. Now a drawing-index agent calls a document MCP server on nobody's behalf, and he would prefer to decide in that same central place which agents are let in.

Workload authorization grants in Claude Managed Agents give such an agent its own identity at an MCP server, with no token or secret to create, store or rotate. The feature is in beta and available by request. Using an identity provider, the central service he already runs, to control which agents get access is also in beta.

Integration details come through the access request. He fills in the form at https://claude.com/form/workload-authorization-grants for his organization and mentions which identity provider the firm uses. The MCP server itself must also support workload authorization grants.